**Self-test: four questions on getting distinctive designs from Claude**

These questions concern Anthropic's sample `<frontend_aesthetics>` snippet, a system prompt passage that encourages Claude to produce better frontend design, and a related product.

**1. A developer likes Space Grotesk and wonders whether the snippet recommends it. Does it?**
It doesn't. The snippet mentions that font as an instance of the common choices on which Claude still converges across generations, and it tells Claude to avoid such convergence. It opens with a similar diagnosis, describing Claude's tendency toward generic, "on distribution" outputs.

**2. Does the snippet prefer dark themes?**
It takes no side. The instruction is `Vary between light and dark themes, different fonts, different aesthetics.` Alongside that, Claude is told to interpret creatively and to make unexpected choices that seem truly designed for the context.

**3. A page uses six colors in equal measure on a flat background. What would the snippet change?**
Both features. It holds that dominant colors with sharp accents beat timid palettes spread evenly, and it wants a cohesive theme maintained through CSS variables, with IDE themes and cultural aesthetics as inspiration. In place of a solid background it asks for atmosphere and depth, built from layered CSS gradients, geometric patterns, or contextual effects suited to the overall look. Fonts should be distinctive as well.

**4. A designer writes no code against the Claude API but wants to refine a layout with Claude step by step. What fits?**
Claude Design, the option for frontend design work outside the API. It supplies design tools and a canvas on which Claude creates designs and iterates on them interactively.